The `sub` claim in your identity provider is normally a person's subject on a self-hosted Claude Managed Agents server; if you set `subject_claim`, the claim it names is used instead. An administrator needs the subject to shut down a departed person's scheduled deployments (agents run at set times), which otherwise keep starting sessions in that person's name. List deployments by the subject, verify that every result shows the person as creator, and archive each one to end the runs permanently.